Four features get their own rules under Resumable Messages, the Claude API beta (header `resumption-2026-10-08`) that lets a paused turn resume in a later request: the SDK, tools, message threads and the Message Batches API. The SDK shows one such interaction. A raw stream doesn't fill `incomplete_content`, the list that shows an unfinished block, but the SDK's streaming helpers move an incomplete block out of `content` and into that list. Items in `incomplete_content` are informational and must not be sent back in `messages`.